**Q: Can I create Zoom breakout rooms from my server? What scope?**

According to the breakout room guide in the Zoom plugin for Claude (in the `anthropics/knowledge-work-plugins` repository), you can create and manage breakout rooms from your app's backend through the Zoom REST API, and creating them requires the `meeting:write` scope. This is the guide's example request:

```javascript
const response = await axios.post(
  `https://api.zoom.us/v2/meetings/${meetingId}/batch_registrants`,
  {
    rooms: [
      { name: 'Room 1', participants: ['user1@example.com'] },
      { name: 'Room 2', participants: ['user2@example.com'] }
    ]
  },
  { headers: { 'Authorization': `Bearer ${accessToken}` } }
);
```

The body holds a `rooms` array. Each object in it has a `name` and a `participants` list of email addresses. The access token travels in an `Authorization: Bearer` header.